# Test plan: threshold compaction in a Python agent that defines tools

**Scope.** An agent built on the Anthropic Python SDK calls Claude Opus 5.6 through the Messages API with `tools` defined. It relies on threshold compaction, the beta feature that summarizes older context partway through an ordinary request once input tokens reach a trigger.

**Test 1: the feature is switched on.** Assert that each request carries the `compact-2026-01-12` beta header and that `context_management.edits` contains an edit of type `compact_20260112`. Both parts are needed to opt in.

**Test 2: the trigger is valid.** When no trigger is configured, compaction begins at 150,000 input tokens. Any configured value must be 50,000 or higher, so the configuration loader should reject 40,000 and accept 50,000.

**Test 3: an empty summary is recognized.** With `tools` in the request, the requested model (Claude Opus 5.6 here) occasionally calls a tool during the internal summarization step and writes no summary. The response then holds a `compaction` block with `content: null`. Run this helper against one response with a summary and one with a null block:

```python
def has_summary(response) -> bool:
    block = next(
        (b for b in response.content if b.type == "compaction"), None
    )
    return block is not None and block.content is not None
```

The agent should replace its history only when the helper returns `True`.

**Test 4: the prevention prompt is present.** Check that `instructions`, the prompt for the summary, explicitly forbids tool calls. This wording is suitable:

```text
Summarize the transcript inside <summary></summary> tags. Include relevant information in the summary for continuing the task in the next context window. Do not call any tools while writing this summary; respond with text only.
```

Skip Test 4 for any code path that uses a message thread, since a message thread doesn't accept `instructions`.